**Q: How do I block SSH sessions in Claude Desktop entirely? Delete the allowlist key?**

Deleting it does the opposite. An unset `sshHostAllowlist` restricts nothing, so the Code tab isn't limited in which SSH hosts it can use. An empty array is different: Claude Desktop counts it as a list that no host matches.

To turn SSH sessions off, set an empty array in every managed source:

```json
{
  "sshHostAllowlist": []
}
```

That means server-managed settings and each computer alike. The copy on the computer matters after each launch until Desktop has fetched server-managed settings, and when a user signs in to another organization or a personal account.